# Two variables that decide prompt cache cost: how often turns pause, and for how long

Prompt caching on the Claude API stores a repeated prompt prefix so later requests read it cheaply. A cache write lasts 5 minutes or 1 hour, and the longer one costs more: on Claude Sonnet 5.5, $2.50 USD against $4 USD per million tokens. A third option is the keep-alive request, a minimal call that refreshes the 5-minute cache during a pause. Anthropic compared all three on a 20-issue triage job on Claude Sonnet 5.5 at `high` effort on September 24, 2026.

**Frequency.** With no pauses, the 5-minute setting averaged 19% cheaper than the 1-hour setting, close to the roughly 20% that the write prices predict. Two-minute pauses fit inside the window, and the saving there was 21% to 24% in every run. Longer pauses reversed the order. With 10% of turns paused, the 5-minute setting cost 54% more on average, with runs ranging from 36% to 73% more. With 5% paused it cost 5% more, which is within run-to-run variation because those pauses landed on small prefixes.

Keep-alive requests did best when pauses were occasional. With pauses of 6 to 32 minutes, they averaged 16% below the 1-hour setting at 5% of turns paused and 8% below at 10%.

**Length.** Once a pause of 6 minutes or more preceded every turn, keep-alive requests lost to the 1-hour setting, and the gap widened as pauses grew. Re-billing each keep-alive session's own tokens at 1-hour prices gave these results:

| Pause before every turn | Keep-alive against 1-hour |
| --- | --- |
| 6 minutes | 7% more |
| 20 minutes | 9% to 10% more |
| 45 minutes | 66% to 73% more |

The 6-minute row leaves out one run in which keep-alive requests timed out.